Conversations go to Anthropic when the Claude Desktop app is pointed at Claude Platform on AWS, Claude Models on Google Cloud (Anthropic managed), or the Claude API. Amazon Bedrock and Google Cloud's Agent Platform work differently: the cloud provider does the processing, in the regions permitted by your configuration. On Microsoft Foundry the Claude models are operated by Anthropic, and the Foundry deployment type determines residency. Separation from Anthropic therefore varies by provider in Claude Desktop on third-party (3P), the deployment mode where the organization chooses its inference provider.